**Where's the toggle that locks down or opens up skill sharing in Claude for our org?**

There isn't a single toggle. Your governance posture, meaning how freely skills and plugins move through the organization, comes from three org-level settings in Organization settings > Plugins & skills, on the Policy tab, plus how you scope plugins:

- **User-created skills:** whether users can build their own skills.
- **Skill sharing:** whether users can hand a skill or plugin they made to a teammate.
- **Publishing:** whether users can publish to the org library.
- **Plugin group access:** which groups see or auto-install each plugin.

The first three are the policy settings; plugin group access is the scoping you apply on top. Decide on the combination as you select your initial settings.